Reviewers at a patent monitoring service have a single checkbox labeled "accurate" for the court ruling summaries that Claude produces. One reviewer ticks it because the summary names the right winner and outcome. Another leaves it blank because a statute is referenced by the wrong section. The developer cannot tell which problem to fix.

Two separate success criteria for legal summarization are hiding in that checkbox. Factual correctness asks whether the summary accurately represents the facts, legal concepts and key points in the document. Legal precision asks whether terminology and references to statutes, case law or regulations are correct and aligned with legal standards.

The disputed summary met the first reviewer's test of factual correctness and failed the second reviewer's test of legal precision. The developer splits the checkbox in two and prints each definition beside it, so both qualities of Claude's summaries are assessed independently.